Twenty-four hours in which all span deliveries fail is enough to stop the Claude API's OpenTelemetry export to an endpoint, and so is a `3xx` redirect from that endpoint. Spans produced during the stop are discarded for that endpoint, and turning export back on doesn't bring them in late. In either situation, the API has disabled the destination, which is the record of the OTLP endpoint and its credentials.